**Q: How do I turn on HD for my camera in the Zoom Video SDK for Web? And can I ask for a particular resolution when showing a participant?**

Pass options to `startVideo()` on the media stream, the object that `client.getMediaStream()` returns after you join the session. According to the Video SDK Web reference in the partner-built Zoom plugin (in the anthropics/knowledge-work-plugins repository), `{ hd: true }` starts video at 720p, and adding `fullHd: true` starts it at Full HD 1080p. Subscribing to a specific quality is a separate call, `attachVideo()`, which takes a user ID and a `VideoQuality` value.

```javascript
// 720p
await stream.startVideo({ hd: true });

// 1080p
await stream.startVideo({ hd: true, fullHd: true });

// Subscribe to a specific quality
await stream.attachVideo(userId, VideoQuality.Video_720P);
```

The same reference says to always check that HD is supported before enabling it; `stream.isSupportHDVideo()` reports 720p support.